**Q: Checking something: the cash balance in an alts brief is the raw platform figure, not net of a call due in a few weeks?**

That's right. The alts-brief skill in Anthropic's Claude for Financial Advisors plugin treats an upcoming capital call as not yet cleared. Claude is told never to describe such a call as funded and never to subtract it from the cash balance the brief reports, so that balance stays the figure the platform returned. The weighing of upcoming calls against cash happens in one place, the first flag of Step 4, "Cash needed for upcoming calls", where the comparison is made and shown to the advisor.